**Q: I've built on the Zoom Video SDK before but never touched live transcription. Which delegate methods relate to it in the Zoom plugin's Linux sample?**

Five methods do, and the sample leaves each as an empty stub. `BotDelegate`, the `IZoomVideoSDKDelegate` subclass in the Zoom plugin's session-join example (anthropics/knowledge-work-plugins), overrides `onLiveTranscriptionStatus`, `onLiveTranscriptionMsgReceived`, `onLiveTranscriptionMsgInfoReceived`, `onLiveTranscriptionMsgError` and `onOriginalLanguageMsgReceived`.

```cpp
virtual void onLiveTranscriptionStatus(ZoomVideoSDKLiveTranscriptionStatus) override {}
virtual void onLiveTranscriptionMsgReceived(const zchar_t*, IZoomVideoSDKUser*,
                                           ZoomVideoSDKLiveTranscriptionOperationType) override {}
virtual void onLiveTranscriptionMsgInfoReceived(ILiveTranscriptionMessageInfo*) override {}
virtual void onLiveTranscriptionMsgError(ILiveTranscriptionLanguage*,
                                        ILiveTranscriptionLanguage*) override {}
virtual void onOriginalLanguageMsgReceived(ILiveTranscriptionMessageInfo*) override {}
```

Four of the names start with `onLiveTranscription`, so a search for that prefix misses `onOriginalLanguageMsgReceived`. That method takes the same `ILiveTranscriptionMessageInfo*` argument as `onLiveTranscriptionMsgInfoReceived`.